**`anthropic.Anthropic()` in the Python SDK**

`anthropic.Anthropic()` creates the client used to call the Claude API from the Anthropic Python SDK. Constructed with no arguments, as shown here, the client reads its API key from the `ANTHROPIC_API_KEY` environment variable, so the key does not appear in the program text.

```python
import anthropic

client = anthropic.Anthropic()
```

Requests such as `client.messages.create` are then made through this `client` object.